A logistics customer's integration has been down for two days, and Marcus, a support lead, has two messages to write. One answers the formal complaint from the customer's technical team, and the other goes to their chief operating officer. He wonders whether both should carry the same amount of detail.

Anthropic's customer-support plugin includes a skill called `/draft-response`, which drafts replies to customers, and it treats these two cases differently. An escalation response should be as long as needed to be thorough, but well-structured with headers. Executive communication follows the rule "Shorter is better": 2-3 paragraphs at most, and data-driven.

Marcus can start with:

```
/draft-response Customer escalation — their integration has been down for 2 days
```

After presenting a draft, Claude offers iterations, including a version for a different stakeholder, which covers the executive note.